Putting an existing organization member into a directly created Claude Enterprise group takes the group's ID, the person's `user_id`, and an Enterprise Admin API key with `write:rbac_groups`. Success returns the new membership as an object of type `rbac_group_member`, including `email` and `created_at`. The Admin API request is `POST /v1/organizations/rbac_groups/{rbac_group_id}/members`, written with the Python SDK as:

```python
client = anthropic.Anthropic()

added = client.beta.organization.rbac_groups.members.add(
    "rbac_group_01UvWxYzAbCdEfGhIjKlMn", user_id="user_01AbCdEfGhIjKlMnOpQrSt"
)
print(added.email)
```